The sign-in to a bootstrap server in Claude Desktop on 3P takes one of two forms. With no identity provider configured, it runs as a device-code flow on the bootstrap server's own origin. With the organization's OpenID Connect provider configured, the user completes a browser sign-in and the app passes that token to the bootstrap server as Bearer. The second form needs version 1.10628.0 or later and is chosen by setting the object key `bootstrapOidc` in an MDM profile or the local configuration file.